**Q: Just checking: in the Zoom Video SDK, `onPropertyChange` gives my video class a fresh suggested resolution and frame rate?**

That's right. The `IZoomVideoSDKVideoSource::onPropertyChange` callback passes two things: the list of supported capabilities, as an `IVideoSDKVector<VideoSourceCapability>*`, and a new suggested `VideoSourceCapability`. The Send Raw Video example for Windows in the Zoom plugin, part of Anthropic's knowledge-work-plugins repository, responds by updating its stored width, height and frame rate from that suggestion. With its log line left out, the handler is:

```cpp
void VideoSource::onPropertyChange(IVideoSDKVector<VideoSourceCapability>* support_cap_list,
                                    VideoSourceCapability suggest_cap) {
    m_width = suggest_cap.width;
    m_height = suggest_cap.height;
    m_fps = suggest_cap.frame;
}
```

The `frame` field carries the frame rate.